# Choosing between `id`, `display_name` and `latest_version_id` in `anthropic_skills`

Each skill returned in the `items` list of the `anthropic_skills` data source, part of the public-beta Anthropic Terraform provider, carries three strings that could be mistaken for one another. Which one to use depends on the job.

**To tell one skill apart from every other, use `id`.** It is the skill's unique identifier. Treat its shape as unsettled, since the format and length of IDs may change over time; a validation rule that expects a fixed length or pattern could stop matching.

**To show a skill to a person, use `display_name`.** It is a human-readable label on a single line, limited to 255 characters. It always has a value: when a Skill is created without one, the label is derived from the `name` field in the frontmatter of the Skill's SKILL.md file. Display names are not unique, so two different skills may share one, and it makes a poor lookup key.

**To find out which version `latest` means, use `latest_version_id`.** It holds the ID of the newest Skill Version, and that version is what a `latest` reference resolves to. A Skill always holds at least one version, so this attribute is always set.

A map keyed on the unique value, with the label kept for display, follows these rules:

```hcl
data "anthropic_skills" "all" {}

output "labels_by_id" {
  value = { for s in data.anthropic_skills.all.items : s.id => s.display_name }
}
```